**Q: I'm wrapping Stripe in an MCP server that emits events. I planned to generate a fresh random ID for every event I send. Any downside?**

Yes, it breaks deduplication. In the MCP Events extension (SEP-3415, Final, created 2026-10-05), the server assigns `eventId`, and when the upstream source has a stable event identifier, the server SHOULD use that value. For Stripe that is the `evt_*` ID. Other examples are a GitHub delivery GUID, a Kafka offset and a Gmail message ID.

One upstream event can surface through more than one path, such as a webhook emit and a poll backfill. With the upstream identifier, both copies carry the same `eventId`, and the client can drop the repeat. A server SDK generates an `eventId` only when you, the author, supply none.